Three parts of a Claude Agent SDK session's context do not change from one turn to the next: CLAUDE.md content, tool definitions and the system prompt. Such material forms a repeated prefix across requests, and the SDK lowers both the latency and the cost of repeating it. The mechanism is prompt caching, and the SDK applies it to this unchanging content automatically.